**Do blocked users need a new session after we raise the limit?**

*I assumed that once our LLM gateway rejects someone for going over budget, Claude Desktop either keeps hammering us with retries or the conversation is dead and they have to start over. Which is it?*

Neither happens if your gateway blocks with HTTP `402`. Claude Desktop doesn't retry a `402` response, so the blocked request isn't sent again automatically. The session also stays usable. As soon as your gateway accepts requests again, for example after you raise the person's limit, their next message in that same session goes through.

A `429` is different: Claude Desktop can retry it for about three minutes or longer unless the response carries `x-should-retry: false`.